So that a reviewer can skim, every core term in a Data Processing Agreement review gets its own brief, standalone block with five parts: the counterparty's language, the playbook's position, the gap, the risk, and proposed redline wording. For a counterparty that refuses to budge, each issue is paired with the fallback recorded in the config CLAUDE.md, and an issue without a fallback gets escalation routing, under the heading "If they won't move". Both formats are set for Claude by the `dpa-review` skill in the privacy-legal plugin of Anthropic's claude-for-legal repository.